Restarting a self-hosted Claude Managed Agents server can delay a risk detection email: when the restart fails a daily check, the email is held until the following daily check. Failure of any check, or reaching the spend limit, likewise means that the check sends nothing. A flagged-session email has a single trigger, which is new high-risk sessions found by a daily check.